`plugin_name_taken`, `registration_pending`, `scan_failed`, `scan_pending`, `skill_name_taken` and `unsupported_charset` had their error and details types relocated in version 2.22.0 of the Anthropic Go SDK (2026-12-14). For beta callers, those types lost the Beta prefix and left the beta namespace. In the same release, the target of a plugin installation setting stopped having an `organization_member` variant.